**Q: Why does Anthropic's customer support agent guide have me build a whole Streamlit app? All I wanted was a good prompt for Claude.**

The app is how you find out whether the prompt is good. It is hard to know how well a support prompt works until you deploy it in a test production setting and run evaluations against it.

The application is small and has three ingredients: the prompt, the Anthropic SDK for calling Claude, and Streamlit, a Python framework, for the chat interface. A `ChatBot` class wraps the SDK calls, and `app.py` sets up the interface. Install the packages and launch it with:

```bash
pip install anthropic streamlit python-dotenv
streamlit run app.py
```

You need Python 3.10 or later and a Claude API key set as `ANTHROPIC_API_KEY`.